An approval gate, in the Go SDK's beta tool runner (`BetaToolRunner`) for the Claude API, is a check placed at the top of a tool's handler function, ahead of the code that does the work. It decides whether the call proceeds. The runner always invokes handlers, so the handler is where a call can be denied. Here `approved` is the application's own function:

```go
if !approved(input.To) {
    return anthropic.BetaToolResultBlockParamContentUnion{}, fmt.Errorf("denied by the user: %s", input.To)
}
```